Splitting one turn into several messages is not treated as an edit when Claude API requests are compared for preserved thinking, the validation of replayed reasoning on models like Claude Mythos 5.1 and Sonnet 5.5+. A tool field left at its default is another minor case that the API ignores, and the content comparison also passes over the thinking blocks themselves. The migration script that reproduces these exclusions is `prefix_diff.py`, and its header lists the smaller cases.